Months after letting a few people text his assistant, a wedding photographer can't remember who they were or what rule is in force. He wants one clear summary and a suggestion for what to do.

Running `/imessage:configure`, from the iMessage plugin for Claude Code (`imessage@claude-plugins-official`), is meant to give him that. The skill tells Claude to read `~/.claude/channels/imessage/access.json` and show the DM policy with a one-line meaning, then the count of allowed senders and their handles. Pending pairings, with their count and any codes, are shown only when the policy is `pairing`.

The skill then tells Claude to end with a concrete next step based on the state. With Full Disk Access granted and someone allowed, the scripted message is "Ready. Self-chat works; {N} other sender(s) allowed." Without Full Disk Access, the step is the instructions for granting it.